Before upgrading a deployment of MCP tunnels in Claude Enterprise, a platform engineer may need two identifiers for the software about to be installed: its version and its digest. Both kinds of value are listed for the tunnel stack, which is deployed either on Kubernetes with Helm or on a Linux host with Docker Compose. The reference topic that holds them is titled Releases.